**Design note: controlling availability and approval of built-in tools**

The built-in toolset of Claude Managed Agents (beta), `agent_toolset_20260401`, answers two separate design questions: whether a tool exists for the agent, and how each call to it is allowed to proceed.

**Availability** works in layers. `default_config` establishes a baseline for all tools, and the `configs` array overrides it tool by tool. Each `configs` entry names its target in `name`, and may repeat that value in an optional `type` field. Two patterns follow. A denylist leaves the defaults alone and sets `enabled: false` on unwanted tools, as in `{"name": "web_search", "enabled": false}`. An allowlist turns the baseline off and re-enables a chosen few:

```json
{
  "type": "agent_toolset_20260401",
  "default_config": { "enabled": false },
  "configs": [
    { "name": "bash", "enabled": true },
    { "name": "read", "enabled": true },
    { "name": "write", "enabled": true }
  ]
}
```

**Approval** is set on the same entries through `permission_policy`. The policy picks one of three treatments for that tool's calls: they run with no confirmation, they need confirmation, or they are sent to the server, which evaluates each call. Because the policy sits on the individual entry, `read` and `bash` can be treated differently within one agent.

Field spellings vary by SDK language:

| JSON field | Java, PHP | C#, Go |
| --- | --- | --- |
| `permission_policy` | `permissionPolicy` | `PermissionPolicy` |

C# and Go also capitalize `Configs`, `Name` and `Type`.